**`openTelemetry: false` and `ANTHROPIC_OPEN_TELEMETRY=false`**

`openTelemetry: false` and `ANTHROPIC_OPEN_TELEMETRY=false` are the two switches that disable native OpenTelemetry tracing in the Anthropic Foundry SDK for TypeScript. Both came with the tracing feature in version 0.6.0, released on 2026-10-14. The first is passed to the client:

```ts
openTelemetry: false
```

The second is set as a variable:

```sh
ANTHROPIC_OPEN_TELEMETRY=false
```

Either one is enough to disable the tracing.